**Forgot to give my running Managed Agents session its memory store. Can I add it now with `sessions.resources.add()`?**

No. `sessions.resources.add()` does not accept the `memory_store` resource type. In Claude Managed Agents, memory stores (public beta collections of text documents that persist across sessions) attach only when the session is created. Decide which stores a session needs up front and pass them in `resources`. For your case, that means creating a new session with the store included, shown here in Python:

```python
session = client.beta.sessions.create(
    agent=agent.id,
    environment_id=environment.id,
    resources=[{"type": "memory_store", "memory_store_id": store.id}],
)
```

The store lives at workspace scope, so the new session can attach the same store you had meant to use.